**Q: Our closing checklist already lists several post-closing items, some of them half done. Am I right that the integration tracker in the corporate-legal plugin picks those up, status and all?**

Yes. The integration-management skill, part of the corporate-legal plugin in Anthropic's claude-for-legal repository, has Claude look for the deal's closing checklist during initialization (`--init`):

```
~/.claude/plugins/config/claude-for-legal/corporate-legal/deals/[code]/closing-checklist.yaml
```

If that file exists, every item marked as post-closing becomes a Day 1 or Day 30 item in the integration workplan, and each one inherits the status it had in the checklist. When Claude then generates the phased workplan, those inherited items are already pre-populated.